One row in a tutoring marketplace's weekly security sheet looks contradictory: it lists who signed off the control and when, yet the result column says nobody has. The developer suspects stale data.

Both columns are right. The Claude Compliance API's Security posture results still show an attestation (a sign-off) of a displayed kind after it goes out of effect. Its `state` is then something other than `in_force` or `null`, and the control's `status` and `rating` are what they would be with no attestation. Here are selected fields of such a manual control:

```json
{
  "id": "oauth_conditional_access",
  "status": "not_attested",
  "rating": "not_attested",
  "attestation": {
    "state": "review_due",
    "attested_at": "2026-11-02T09:30:00.008771Z"
  }
}
```

The sheet should take the result from `rating` and mark the sign-off as lapsed. An out-of-effect attestation of a kind that the response leaves out, such as Failed, stays `null`.